The Patlytics connector in the Claude marketplace exposes five tools, and every one of them is read-only. Their names are:

- `find_similar_patents`
- `get_patent`
- `list_portfolios`
- `list_vault_patents`
- `search_npl`

Together they cover semantic patent search, patent lookup, non-patent literature search, and listings of the organization's Workspace patents and the user's Patent Vault.